**Quick syntax check: on, off and omitted for dynamic workflows in Managed Agents?**

The setting is the `workflows` member of the agent's top-level `multiagent` field, on the `multiagent_20261001` type (Claude Managed Agents, beta; Amazon Bedrock doesn't take this type). Dynamic workflows let the agent write a program that runs many agents in phases in the background. As Python values:

```python
on      = {"type": "multiagent_20261001", "workflows": {"type": "enabled"}}
off     = {"type": "multiagent_20261001", "workflows": {"type": "disabled"}}
omitted = {"type": "multiagent_20261001"}  # workflows are on
```

The third form behaves like the first, because enabled is the default for this type. Turning workflows off always takes the explicit `disabled` value. When you want them on, write `enabled` out anyway, add a `system` prompt line about when to start a run, and give the session a budget.